**Typewriter-style output on stdout?**

*Claude API, Rust SDK. Want each streamed piece visible the moment it lands. `println!` per chunk?*

Use `print!` so the pieces join up without added line breaks, and flush stdout after each one so it appears immediately. The flush needs `use std::io::Write;` at the top of the file.

```rust
use std::io::Write;

let mut stream = client.messages().create_stream(params).accumulate().await?;
while let Some(event) = stream.try_next().await? {
    if let Some(text) = event.text_delta() {
        print!("{text}");
        std::io::stdout().flush()?;
    }
}
```

Here `event.text_delta()` supplies the text delta, meaning the new fragment of Claude's reply carried by that event. Events without text are skipped, so nothing is printed or flushed for them.